Twenty tools, spanning agents, folders, prompts, uploads, runs, accounts, workspaces, billing and usage, come with one document-workflow connector in the Claude marketplace. They are easy to recognize because they share a prefix, `kolena_`, seen for example in `kolena_get_billing_summary` and `kolena_create_upload_target`. The connector that supplies them is Kolena, which codifies repeated document reviews into Agents.